Wanting its lead agent to stop improvising new helpers, a car-rental company flipped the most obvious switch. Now the lead no longer calls the damage assessor or the pricing specialist either, though the team built both for that purpose.

The developer chose the broader of two settings on the `multiagent_20261001` type in Claude Managed Agents (beta):

- `subagents: {"type": "disabled"}` stops delegation to agents the coordinator (the lead agent) defines itself, and it turns off the roster, its list of prepared agents, as well.
- `subagents.inline_agents` set to `{"type": "disabled"}` stops the self-defined agents and keeps the roster usable.

The company needs the second, with `subagents` itself enabled as it is by default. If dynamic workflows are on, `inline_agents` under `workflows` has to be disabled in the same way, and the two specialists go in `workflows.predefined_agents`.